Lights, locks and thermostats are controlled by a home automation agent built on the Claude API, and its eval shows one candidate Claude model well behind another. Reading the failed runs, the developer notices that the test rig throws out the way the trailing model formats some tool calls, and it never does this to the other model.

That pattern is a harness bug confounding the comparison, not a capability difference. The harness is the code that runs the eval, and a tool-calling convention that it rejects from only one model says nothing reliable about which model is better at the task.

When a `/claude-api hillclimb` loop has compared models, its report classifies failures per model before quoting any gap. It then gives the gap twice: once with the rejected attempts included and once without them.